**Q: I want an alert that fires when Claude Code gives up on an API call after retrying. Which telemetry event tells me that?**

Alert on `claude_code.api_retries_exhausted`. Claude Code's OpenTelemetry export logs this event a single time when an API request ends in failure after more than one attempt. A request that fails after just one attempt doesn't meet that condition.

Keep in mind that the event arrives alongside the final `api_error` event for the request. If your alert rules watch both event types, one abandoned request can trigger both, so choose `claude_code.api_retries_exhausted` for the "retried and still failed" signal. Events travel over the logs/events protocol, so telemetry and a logs exporter must be on:

```bash
export CLAUDE_CODE_ENABLE_TELEMETRY=1
export OTEL_LOGS_EXPORTER=otlp
```